A vendor sells a market-research assistant to enterprises, and each customer wants it deployed through the cloud provider it already buys from. One is on AWS, one on Google Cloud, and one on Microsoft. The vendor wants a single model that every deployment can share.

Claude Fable 5.1 (`claude-fable-5-1`), launched on September 1, 2026 for long-running agentic coding, knowledge work, and research, is offered in five places:

- the Claude API
- Claude in Amazon Bedrock
- Claude Platform on AWS
- Claude Models on Google Cloud (Google managed)
- Claude in Microsoft Foundry

The AWS customer therefore has two routes, Claude in Amazon Bedrock or Claude Platform on AWS. The Google Cloud customer uses Claude Models on Google Cloud (Google managed), the Microsoft customer uses Claude in Microsoft Foundry, and the vendor's own hosted version can call the Claude API.